A C# program that runs Agent Skills on the Claude API and needs the output file takes two steps to read it: download the file by id with `client.Files.Download(fileId)`, then call `ReadAsStream()` on the download response. The request that produces the file uses the non-beta `client.Messages` path of the Anthropic C# SDK. It includes the code execution tool `CodeExecutionTool20260521` and lists the skills as `Skills = [new SkillParams { ... }]` on a `ContainerParams` object.